Before opening her first pull request against anthropics/anthropic-sdk-python, Hana, a QA engineer, wants to check that her change breaks nothing. She wonders what the test suite talks to and whether something has to be running beforehand.

According to the CONTRIBUTING.md of the Anthropic SDK for Python, most tests require a mock server set up against the OpenAPI spec. The mock server it links to is steady, at github.com/dgellow/steady. The repository provides a script for it:

```sh
$ ./scripts/mock
```

The tests have their own script:

```sh
$ ./scripts/test
```

Hana starts the mock server first, since most of the suite depends on it, and then runs `./scripts/test`.